Tasting notes pile up in a wine-cellar app, and they are screened in groups at the end of each day. The prompt is written, with all the notes and unsafe categories inside it. What remains is picking a model and an output limit on a small budget.

Anthropic's batch content moderation example makes this request with the Python SDK for the Claude API:

```python
response = client.messages.create(
    model="claude-haiku-4-5-20251001",
    max_tokens=2048,
    messages=[{"role": "user", "content": assessment_prompt}],
)
```

The Haiku model is chosen for its lower costs. `max_tokens`, which limits the length of the response, is increased to 2048 to handle batches; the single-message `moderate_message_with_definitions` example uses 200. The whole `assessment_prompt`, the string holding the notes and categories, travels as one user message. If responses grow longer, `max_tokens` might need to go higher.